Tier placements in a differentiated social studies lesson are provisional: the teacher plan must say outright that groups can be revised after the formative check. It also records who is currently in each tier and on what basis, for instance "Default profile applied — no diagnostic data available". Separately, the plan reprints the early-finisher task that appears on all worksheets via `from_shared: anchor_activity`, with a single line for the teacher about timing and the disciplinary reasoning involved. Anthropic's `k12-lesson-differentiation` skill calls these parts Flexible Grouping and Anchor Activity.